**A gateway URL that waits for user approval**

When a bootstrap server hands Claude Desktop on 3P a gateway address for Microsoft Foundry traffic, the user may have to approve it before it takes effect. Approval is skipped by default only if machine-scoped device management set the bootstrap server's address, and `trustBootstrapDelivery` can override the default. The same address placed in an MDM profile or the local configuration file applies without approval. This consent rule attaches to the key `inferenceFoundryBaseUrl`.